Dmitri's team once tried a script that sent each diff to a single prompt and pasted the answer into the pull request. Half the warnings described bugs that didn't exist, and developers stopped reading them. He wants automated checking that tests its own claims before bothering anyone.

Code Review for Claude Code, available on Team and Enterprise plans but not for organizations with zero data retention enabled, is built with such a check. When a review runs on a GitHub pull request, multiple agents analyze the diff and the surrounding code in parallel. Each agent looks for a different class of issue. A verification step then checks the results against actual code behavior to filter out false positives, meaning reports of problems that aren't real. The findings that remain are posted as inline comments on the affected lines.